The `speed` setting, given the value `"fast"`, enables fast mode for Claude Fable 5.2 in Messages API requests. The same setting works on three platforms: the Claude API, Claude Models on Google Cloud (Anthropic managed), and Claude Models on Google Cloud (Google managed).

```text
speed: "fast"
```

On Claude Models on Google Cloud (Google managed), Google Cloud sets the prices, so check cloud platform pricing when estimating the cost of fast mode requests there.